**Q: Is the PagerDuty connector in Claude Tag enough by itself, or do I need to install something alongside it?**

Pair it with the PagerDuty plugin from Anthropic's plugin marketplace. The two pieces do different jobs: the connector gives Claude Tag a credential and an allowed host for PagerDuty's HTTP API, and the plugin is what lets Claude know how to call that API.

Getting both is easy. When the PagerDuty connect form offers a box for including the plugin, keep it selected. When it doesn't, add the PagerDuty plugin from the **Skills and plugins** tab in the Claude Tag settings.